**`claude -p` inside a `package.json` script**

A `claude -p` call, Claude Code's non-interactive mode, can be wrapped in a build script so that Claude serves as a project-specific linter or reviewer. This `lint:claude` script sends the diff against `main` to Claude and asks for typos:

```json
{
  "scripts": {
    "lint:claude": "git diff main | claude -p \"you are a typo linter. for each typo in this diff, report filename:line on one line and the issue on the next. return nothing else.\""
  }
}
```

`npm run lint:claude` runs it. Because the diff is piped, Claude needs no Bash permission to read it, and the escaped double quotes keep the script portable to Windows.